"Do I have to write this control from scratch?" asks the web developer of a museum audio-guide scripting tool. Each museum will pay for its own Claude usage, and the account page needs something to click that starts the connection.

The arrangement is Linked billing, in which a customer approves an app and its Claude organization pays for the requests billed to it. Anthropic documents a button for it, named "Link your Claude organization", and that documentation includes the button's HTML and CSS. The developer can take the markup and styling from the buttons page of the OAuth apps documentation and skip writing a version by hand. The approval itself happens on Anthropic's page at `auth.claude.com`, outside the tool.

Linked billing belongs to Claude Platform OAuth, a Beta Service on the Claude API. Its behavior can change, and it might not be suitable for production use.